**Claude apps gateway start-up warnings added in 2.1.319**

The Claude apps gateway received new start-up warnings in Claude Code 2.1.319. One kind concerns policies that have no `desktopHome` and rely on `coworkTabEnabled: false` or `chatSessionRetentionDays`; these warnings were added ahead of Claude Desktop's November 10 change. A separate boot warning covers a case where one policy lists a custom model id by name and another policy's `availableModels` also allows that id.